Before committing to a design, a volunteer for a birdwatching society wants to register a bare-bones assistant for sighting reports and add the details later. She expects a long form of mandatory settings and a nested request structure.

Claude Managed Agents asks for two fields. An agent, the persisted configuration that sessions reference by ID, requires only `name`, a human-readable string, and `model`, a Claude model ID. The API is flat, so both sit at the top level of the body sent to `POST /v1/agents`, with no `agent:{}` wrapper object around them:

```json
{
  "name": "Sighting report helper",
  "model": "claude-opus-5-6"
}
```

The remaining fields (`system`, `tools`, `mcp_servers`, `skills`, `description`, `multiagent` and `metadata`) are optional and also top-level. She creates the agent once, stores its ID, and updates it in place as the project grows.